**Q: `joinMeeting` dies instantly. Zoom Meeting SDK, React Native. What do I check?**

The React Native Meeting SDK troubleshooting guide in the Zoom plugin (part of Anthropic's knowledge-work-plugins repository) lists three checks for a `joinMeeting` call that fails immediately. First, validate the format of the meeting number, and validate the password as well. Second, confirm that SDK initialization succeeded before the join was attempted. Third, check the validity window of the JWT (JSON Web Token), meaning the span of time during which that token is valid. Those checks cover the meeting details you pass in, the state of the SDK at the moment of the call, and the timing of your token.